Cleaning up a site address before it goes into a Claude Managed Agents web filter means reducing it to the hostname. Remove the `https://` scheme, remove a port such as `:443`, and remove a leading `*.` wildcard. Convert non-ASCII names to `xn--` Punycode. Lowercasing is unnecessary because comparison is case-insensitive, and a single `/` at the end does no harm. What remains, for instance `docs.example.com`, is the form that `allowed_domains` and `blocked_domains` accept on the `web_search` and `web_fetch` tools.